# Runbook: auditing tool use overhead across a multi-cloud Claude fleet

Use this runbook when several services call different Claude models with `tools` and share one cost spreadsheet. The value being audited is the tool use system prompt, which the Claude API adds automatically. Its size varies with the model and the `tool_choice` setting, and the counts below assume at least one tool.

**Step 1: record the full version for each service.** A row labelled only "Sonnet" cannot be checked, since each version has its own size. With `auto` or `none`, the counts are 497 tokens on Claude Sonnet 4.6, 354 on Claude Sonnet 5, 286 on Claude Sonnet 5.5 and 285 on Claude Sonnet 5.6.

**Step 2: do not delete a row just because its model is retired.** A retired model may still be offered on other cloud platforms. Note the platform beside it:

- Claude Sonnet 4.5 is retired, except on Amazon Bedrock (bedrock-runtime).
- Claude Opus 4.1 is retired, except on Claude Models on Google Cloud (Google managed) and Bedrock.
- Claude Opus 4 and Claude Sonnet 4 are retired, except on Claude Models on Google Cloud (Google managed).

**Step 3: fill in the 4.5 rows.** Claude Opus 4.5, Claude Sonnet 4.5 and Claude Haiku 4.5 all take 496 tokens under `auto` or `none` and 588 under `any` or `tool`.

**Step 4: fill in the oldest rows.** Claude Opus 4.1, Claude Opus 4 and Claude Sonnet 4 take 313 tokens under `auto` or `none` and 315 under `any` or `tool`, a difference of just 2.

**Step 5: flag planned moves.** A service leaving Claude Sonnet 4 for Claude Sonnet 4.6 with `auto` goes from 313 to 497 tokens per request, while one leaving Claude Sonnet 4.5 for Claude Sonnet 5.6 goes from 496 to 285.